One `auth` object carries both the kind of a Claude Tag Bundle credential and the settings for that kind, side by side. A credential that sends HTTP headers is `bearer`. One that sends a username and password by HTTP Basic authentication is `basic`. A Google service account key is `gcp_service_account_key`, and the fourth kind is `oauth2_jwt_bearer`. These four are what the Claude Tag API can add, update and delete; the API is in beta and serves Claude Enterprise organizations only. The field that holds the chosen name is `auth.type`.